Staff at a regional brewery already chat with Claude through a Claude Enterprise plan that the company bought on AWS Marketplace, and its developer has a direct Anthropic account with several workspaces. He now wants to build a keg-tracking assistant billed through AWS and assumes his existing setup will show up there.

It won't. Each sign-up for Claude Platform on AWS, the Claude API platform that Anthropic operates and AWS Marketplace bills, provisions a new Anthropic organization tied to the AWS account. That organization is separate from every other one the brewery has with Anthropic, and the Marketplace-procured Claude Enterprise organization is no exception. API keys, workspaces and Claude Console settings from an existing organization are not inherited. He has to create workspaces in the new organization, redo the configuration, and switch the assistant to Claude Platform on AWS authentication: AWS credentials or a key generated in the AWS Console.